**Glossary: environments in Claude Managed Agents**

Claude Managed Agents is a beta feature that uses the beta header `managed-agents-2026-04-01`. The beta is offered on the Claude API, Amazon Bedrock, Claude Platform on AWS, and Claude Models on Google Cloud (Anthropic managed). These terms come up when deciding where an agent executes its work.

**Environment.** The setting that determines where an agent's tools and code run. It comes in two kinds, cloud and self-hosted.

**Sandbox.** The isolated workspace, such as a container, in which the agent runs commands and works on files.

**Cloud environment.** The option in which Anthropic runs the sandbox. Every session receives its own fresh Linux container on Anthropic-managed infrastructure, already stocked with common languages, databases, and utilities. The developer operates nothing, but does pick the network rules and any extra packages.

**Self-hosted sandbox.** The option in which the sandbox lives on the developer's infrastructure. Claude continues to run on Anthropic's side and determines which tool to call next.

**Worker.** The program a developer runs for a self-hosted sandbox. It executes the agent's bash and file tool calls, returns each result, and can serve custom tools as well.

**MCP tunnel.** A way to reach a private MCP server, such as one fronting a company wiki, from either kind of environment. Connections to an agent's MCP servers come from Anthropic, not from the worker. Tunnels are in research preview, need an access request, and are available only on the Claude API.

**Self-hosted Claude Managed Agents.** A different and larger arrangement: the developer runs the entire Managed Agents service and stores agents, sessions, and session history on their own infrastructure. By default, each model request still sends the conversation history and tool results to Anthropic. Access goes through your Anthropic account team.